The next-steps decision tree is the set of options that closes a review by `/hiring-review`, the offer-letter review skill in the employment-legal plugin of Anthropic's claude-for-legal repository. It has five default branches: draft the X, escalate, get more facts, watch and wait, and something else. The skill describes these defaults as "a starting point, not a lock-in," and it instructs Claude to customize the options to whatever the review just produced.